Claude Code, Anthropic's AI coding tool, was taking on a larger role at Rakuten when Anthropic published its case study on the company. Rakuten was expanding its use of the tool from handling quick tasks to managing complex workflows that run for multiple hours. The case study describes this expansion as under way, and says those multi-hour workflows will become routine parts of development at the Japanese technology company.